Naming things is the snag for a developer of a wedding photography studio's client assistant. He has a container for a photographer's logins and a Slack login going inside it, and he wonders whether one label has to cover both.

It does not. In the Ruby SDK for Claude Managed Agents, a vault (the container for MCP server credentials) and each credential inside it take their own `display_name:`. The person's name suits the vault, and the service's name suits the credential. Both calls sit under `client.beta`:

```ruby
vault = client.beta.vaults.create(
  display_name: "Alice",
  metadata: {external_user_id: "usr_abc123"}
)

credential = client.beta.vaults.credentials.create(
  vault.id,
  display_name: "Alice's Slack",
  auth: auth
)
```

So the vault reads `"Alice"` and the credential reads `"Alice's Slack"`. The `auth` variable is the hash describing the login, with `type: "mcp_oauth"` for an OAuth credential to an MCP server.